A proxy in front of an auction house's lot-description writer cuts off a response that carried a seller's renewed Claude credentials. The developer would rather recover than ask the seller to reconnect.

Linked billing, in the Claude Platform OAuth beta, allows one repeat. A refresh replaces the refresh token that was sent. The first time the replaced token returns to `auth.claude.com` within 30 seconds, it yields a new pair of tokens and revokes the pair that the app never received. One exception applies: if that token was under 30 seconds old when it was replaced, even the first repeat gets `invalid_grant`. A later repeat inside the 30 seconds gets `invalid_grant` too. In both of those cases the connection to the customer stays. A repeat that lands after 30 seconds is different, because it ends the connection and revokes every token.